Beyond the Claude API itself, strict tool use (`strict: true` on a tool definition, which makes Claude's tool inputs follow a JSON Schema) is offered on three clouds. AWS has it through Amazon Bedrock, Amazon Bedrock (bedrock-runtime) and Claude Platform on AWS. Google Cloud has it through Claude Models on Google Cloud, in both the Anthropic managed and Google managed forms. Microsoft Foundry offers it as well.